**Quickest way to stop risk detection checks in self-hosted Claude Managed Agents? I'd rather not edit config files.**

You can do it from the console on your server. On the **Risk detection** page, click **More actions** and then **Turn off risk detection**. That stops the checks.

Turning off the feature on the server too is a separate step, and that one does involve the settings file: you set `serve: false` under `risk_detection` and apply the change. If you ever take that second step, first resume any paused agents that you want to run again, because the console can't resume them afterward.